Your app has to prove its own identity each time it renews a customer's tokens in Claude Platform Linked billing (beta). The proof is `client_id` plus a JWT that your identity provider issues for the app's **Expected audience**, set up as its client authentication. That JWT is the client assertion. It travels in a plain HTTP POST, since no SDK covers the host. This Python function reads it from a file and doesn't recover from failures:

```python
import os
from pathlib import Path

import httpx2  # comes with the Anthropic SDK


def refresh_tokens(refresh_token: str) -> dict:
    assertion_file = Path(os.environ["CLIENT_ASSERTION_FILE"])
    response = httpx2.post(
        "https://auth.claude.com/v1/oauth/token",
        json={
            "grant_type": "refresh_token",
            "refresh_token": refresh_token,
            "client_id": "clid_01ABcDeFgHiJkLmNoPqRsTuV",
            "client_assertion_type": "urn:ietf:params:oauth:client-assertion-type:jwt-bearer",
            "client_assertion": assertion_file.read_text().strip(),
        },
        timeout=10,
    )
    if not response.is_success:
        raise RuntimeError(f"Refresh failed: {response.status_code} {response.text}")
    return response.json()
```